**Budgeting question: is Claude Mythos 5.2 pricier than Claude Fable 5.2? I need per-token numbers and model IDs for a cost estimate.**

They launched at the same price. When Anthropic released both models on November 9, 2026, each cost $8 USD per MTok (million tokens) of input and $40 USD per MTok of output. At those rates, 2 MTok of input plus 0.5 MTok of output came to $16 + $20 = $36 on either one. The IDs were `claude-fable-5-2` and `claude-mythos-5-2`, and both were built for demanding reasoning and long-horizon agentic work.

Access was what separated them. Claude Mythos 5.2 was available only to organizations verified through Anthropic's verification programs, such as the Cyber Verification Program, so confirm your status before planning around it.